Dmitri copies several fields from a session object into his update request, changes the name, and gets a rejection. One of the copied fields is a list of IDs beginning with `vlt_`.

That list is the problem. Update Session, the beta Managed Agents endpoint of the Claude API (`POST /v1/sessions/{session_id}`), defines a `vault_ids` body parameter, an array of vault IDs (`vlt_*`) to attach to the session. It is reserved for future use and not yet supported, and requests that set it are rejected. The field does appear in the returned session object, with values such as `vlt_011CZkZDLs7fYzm1hXNPeRjv`, but it cannot be sent in an update.

Dmitri removes `vault_ids` from the body and sends only his change:

```json
{
  "title": "Quarterly report draft"
}
```